An archive of three hundred incident reports to analyze is a broad job for one agent, and so is a question whose answer is spread across many sources. Claude Managed Agents addresses work on that scale by letting the agent run many agents in phases, in the background. A developer facing this kind of task should reach for dynamic workflows, set on the agent as follows:

```
multiagent: {type: "multiagent_20261001", workflows: {type: "enabled"}}
```